**In how many conversations or sessions did a skill appear?**

The unit of counting depends on the product: claude.ai activity is measured in conversations, while Claude Code and Cowork activity is measured in sessions. Get Skill Usage (`GET /v1/organizations/analytics/skills` in the Claude API, Claude Enterprise plan, `read:analytics` scope) therefore names the fields differently. The conversation figure is `distinct_conversation_skill_used_count` inside `chat_metrics`, and the session figure is `distinct_session_skill_used_count` inside both `claude_code_metrics` and `cowork_metrics`. Over a date range, treat them as approximations whose error is typically below 2%, and handle null, which appears on aggregated rows where no distinct count can be computed.